More than 20 million lines of backend code, together with indexing trouble in earlier tools, made Spotify's very large repositories (monorepos) look like a doubtful fit for agents. The worry did not hold up, although the company had to iterate on its CLAUDE.md files so that Claude understood Spotify's tooling. Niklas Gustavsson, who had that concern originally, told Boris Cherny on Office Hours that Claude works "amazingly well" there. He did not specify a model version for that assessment.